Priya runs a small data engineering team and wants her two newest hires to get better at the technical side of their jobs. She already works in Claude most days and would like a way to reach serious training material from there.

The O'Reilly listing in the Claude marketplace, at claude.com/marketplace/plugins/oreilly, addresses this. It connects Claude to O'Reilly's catalog of technical and professional skills development resources, which the listing calls extensive and high-quality. Its stated purpose is to let users "Discover O'Reilly's expert learning content."

To set it up, Priya opens that page and selects "Add to Claude," a link that opens in a new tab. Because the catalog covers professional skills as well as technical ones, she can look for material on leading a team for herself in the same place.